A longtime Minecraft player trying the Agent Battle workshop sends the bot underground, where it is surrounded by stone. She checks what the bot reports about its surroundings and sees stone listed exactly once. She suspects a bug.

The single entry is intended. In the `GET /state` response of the Agent Battle bot server (anthropics/cwc-workshops), the `nearby_blocks` field covers blocks within 16 and is deduplicated by name: each block type appears once, and the entry kept is the nearest one. The reason is payload size. Without deduplication the state would blow up with hundreds of stone entries. Each entry gives a name, a position and a distance:

```jsonc
"nearby_blocks":   [{"name","pos","distance"}],   // within 16, dedup by name (nearest)
```

The list tells her where the closest block of each type is, and it does not tell her how many of that type are around.